**More Message Batches than fit on a page: gathering them in Python**

A team has created many Message Batches and wants them all in one Python list. The Claude API hands back list results a page at a time, so several fetches may be involved. The simplest approach is an ordinary loop:

```python
from anthropic import Anthropic

client = Anthropic()

all_batches = []
for batch in client.messages.batches.list(limit=20):
    all_batches.append(batch)
```

Iteration continues past the first page, with additional pages fetched in the background of the loop when required. The Anthropic Python SDK calls this behavior auto-pagination.